A user may already have started working in Claude Desktop on third-party (3P) on a new device, or may have a different OS user name or home-directory path there. A folder copy by an administrator fits neither situation, since it replaces the data on the new device and depends on a matching user name and path. Both situations call for an export and import through a zip file, where the imported data is added alongside what is already present.